`invalid_tag_value` (HTTP 400) is the error that the Claude Admin API for project tags, including its Add Project Tag Value endpoint, returns when a tag value is badly formed. A valid value is a string of 1 to 256 characters. It has no leading or trailing whitespace, no `anthropic:` prefix in any letter case, and no control, line-break, invisible or blank-looking characters. A project's tags additionally take `null`, which removes a key's value. This API is in beta for eligible Claude Enterprise organizations.